**invoice-chase: the limit of the PayPal cross-reference**

In Anthropic's small-business plugin, the invoice-chase skill cross-references overdue invoices against PayPal history, but that check only catches payments made through PayPal. A customer who settled by check or by ACH bank transfer may still show as overdue in accounts receivable (AR). The skill therefore tells Claude to put this note in the summary: "PayPal history only — check/ACH payments not verified." The owner then confirms before a reminder is sent.